**Escalation routes in the customer-escalation skill: how many, and where does a frontline agent send a tricky ticket?**

The customer-escalation skill in Anthropic's customer-support plugin defines five paths: L1 → L2, L2 → Engineering, L2 → Product, Any → Security and Any → Leadership. L1 means frontline support, and L2 means senior support. A frontline agent uses L1 → L2, which goes to senior support or technical support specialists, when an issue requires deeper investigation, specialized product knowledge or advanced troubleshooting. That handoff should carry a ticket summary, the steps already tried and the customer context.